**`ResourceUpdateParams`**

`ResourceUpdateParams`, from the package `com.anthropic.models.beta.sessions.resources`, carries the parameters for updating a session resource in the beta Claude Managed Agents Java API. It holds the session ID, set through `.sessionId(...)`. The ID of the resource being changed is passed separately as the first argument of `sessions().resources().update(...)`. Below, `repoResourceId` identifies a mounted GitHub repository.

```java
import com.anthropic.models.beta.sessions.resources.ResourceUpdateParams;

client.beta().sessions().resources().update(repoResourceId, ResourceUpdateParams.builder()
    .sessionId(session.id())
    .authorizationToken("ghp_your_new_github_token")
    .build());
```